**Describing a plugin eval case in YAML**

A Claude Code plugin eval case that must refer to other files, or whose author prefers YAML to Markdown frontmatter, uses `case.yaml`, either beside `prompt.md` or in its place. The flat list of `prompt.md` fields is split in two there. Seven fields are nested beneath `execution:`, namely `model`, `max_turns`, `timeout_seconds`, `allowed_tools`, `disallowed_tools`, `append_system_prompt`, and `env`. Five stay unnested: `description`, `tags`, `plugins`, `runs`, and `expected_outcome`. Both `name` and `schema_version: "1.1"` are mandatory in this file. `claude plugin eval` needs Claude Code v2.1.269 or later.